"Claude Agent" is one of the names that partners may use when they integrate Claude Managed Agents (beta) and want to reference Claude in their product. Anthropic's branding guidelines list it as allowed and mark it as the preferred wording for dropdown menus. Similar-looking labels are treated differently: "Claude Code Agent" and "Claude Cowork Agent" are not allowed.